**Claude Mythos 5.2: what it is and who can use it**

Claude Mythos 5.2 and Claude Fable 5.2 are one model offered under two names. Their specifications match and so do their prices. What separates them is the audience: Anthropic makes Claude Mythos 5.2 available only to organizations that have been verified through one of its verification programs. An organization that wants the model applies to whichever program covers its use case. The Cyber Verification Program is one such program.

The model was released on November 9, 2026. Its lifecycle status is Active (verification required), and Anthropic commits to retiring it no sooner than November 9, 2027, one year after release.

Claude Mythos 5.2 accepts text and images and produces text. Its context window holds 1M tokens, and a synchronous Messages API request can return up to 128K output tokens. Two dates describe what it knows. The reliable knowledge cutoff is the date through which a model's knowledge is most extensive and reliable, and for Claude Mythos 5.2 it is June 2026. The training data cutoff is June 2026 as well.

Thinking on Claude Mythos 5.2 is adaptive and always on. With adaptive thinking, the model decides for itself how much to think, and the developer steers that decision through the effort parameter. On the Claude API, effort defaults to `high` for this model. Adaptive thinking differs from extended thinking, which is the manual mode on earlier models that is controlled with `budget_tokens`.